**Q: How do I hook Slack up to legal-builder-hub?**

The steps depend on where you run the plugin. The `cold-start-interview` skill of `legal-builder-hub` (anthropics/claude-for-legal) gives example instructions for a Slack connector that shows as not connected:

- **Claude Cowork:** go to Settings → Connectors → Add → Slack, then sign in.
- **Claude Code:** add the Slack MCP to your config, or add it via `/mcp`.

The plugin uses Slack for new-skill and update notifications, and connecting it makes those notifications real-time. The plugin works without it. After adding the connector, you can run the skill with `--check-integrations` to re-run only the integration-availability check.